**Plugins API availability**

The Plugins API in the Claude API, which includes List Plugins (`GET /v1/organizations/plugins`, the call that lists an organization's Plugins), is available to Claude Enterprise organizations only. Two kinds of organization are explicitly excluded. Claude Platform organizations, also called Claude Console organizations, have no access to it. Organizations with HIPAA readiness enabled have no access to it either.